Does downloading plugin files for review show up on the Compliance API Activity Feed? In a Claude Enterprise organization it can, when the archive belongs to a member-owned plugin, although the feed does not guarantee an entry. No other kind of Plugins API read is logged, so fetching installation settings, shares or marketplaces adds nothing to the feed. When a download entry is present, its event name is `claude_plugin_archive_accessed`.